**The prefix check and its place in line**

The prefix check in Claude API preserved thinking asks one thing about a replayed `thinking` block: is the conversation before it unchanged? It runs second. The API reaches it only after the model check, which asks whether the current model reads blocks from the model that produced them. The two checks share the same response. A change of model alone never fails the prefix check, since the request's `model` field is outside the conversation record.